`/schedule` sets up a scheduled task in Claude Cowork when typed in the prompt; opening Scheduled in the Cowork sidebar is the other route. For a weekly renewal risk audit, the command looks like this:

```
/schedule Every Monday at 7am, rerun the renewal risk audit on the current 90-day book, refresh the artifact, and DM me any account that moved to red since last week.
```